**Q: I'm on an individual plan. Where do I change which sites Cowork's shell commands can reach?**

A: Open **Settings > Capabilities** and make sure **Use the internet while making files** is on. Then click **Manage** next to **Allowed websites** and set **Which sites to allow**. The choices are **None**, **Standard download sites only** and **Any website**. The setting controls the shell commands that Claude runs in a virtual machine when a Cowork task runs on your computer.

The Free plan is different: **Use the internet while making files** appears there without **Allowed websites**. These steps are for individual plans only. On Team and Enterprise plans, an admin sets network access for the whole organization in **Organization settings > Capabilities**.